Someone who wants the Claude Code Desktop app while authenticating through a cloud provider uses Claude Desktop on 3P. Support is partial and covers five providers. For two of them, Google Cloud (Anthropic managed) and Claude Platform on AWS, the installed Claude Desktop must be v19.9903.0 or newer. The remaining three are Google Cloud (Google managed), Amazon Bedrock, and Microsoft Foundry; on Bedrock and Foundry, Claude Desktop on 3P is the only way to use Desktop.